**Q: I assumed the RAG part of the Claude with Amazon Bedrock course stops at embeddings. Does it cover anything like BM25 or reranking?**

It goes beyond embeddings and covers both. RAG stands for Retrieval Augmented Generation, which is the name of the module in Claude Academy's "Claude with Amazon Bedrock" course. After an introductory lesson, the module covers text chunking strategies and text embeddings, then explains the full RAG flow and has a lesson on implementing it.

Four more lessons follow: BM25 lexical search, a multi-search RAG pipeline, reranking results and contextual retrieval. A quiz on Retrieval Augmented Generation ends the module.